**Q: A lot of my week is routine calls and short check-ins, and I really don't want pages of research on each one. How much does Common Room's weekly prep skill write for those?**

Those meetings get the two lighter research levels. The briefing guide for the weekly-prep-brief skill, part of the partner-built Common Room plugin, sets Standard depth for a routine call with a mid-market customer. Standard means abbreviated account research plus the key attendee. For a quick check-in with a small account, the guide sets Minimal depth, which is 3-4 bullets and a single attendee. Full depth goes to strategic accounts, open deals, renewals within 90 days and first meetings with brand new prospects.